**Joined late result (async tools, Claude Messages API)**

A joined late result is one `tool_result` block that combines several outputs collected for a single async call. It exists because a message holds one result per call. The block carries the `status` of the newest output, and text outputs are separated by a line break. Only late outputs are joined: none is ever merged into the call's first running result, the initial block with `status: "running"`. Here the newest output still reports running work:

```json
{
  "type": "tool_result",
  "tool_use_id": "toolu_01",
  "content": "Job 4 is still running. Stage 1 done.\nJob 4 is still running. Stage 2 done.",
  "status": "running"
}
```